When you register an OpenTelemetry destination through `api.anthropic.com`, the request has to say who you are and what kind of body it carries, and the Claude API example also names a version. Identity comes from your Anthropic API key, presented as a Bearer token. The JSON body is declared by a content type, and the version value is `2026-10-21`. For `POST /v1/organizations/telemetry_destinations`, these become three headers: `Authorization: Bearer $ANTHROPIC_API_KEY`, `Content-Type: application/json`, and `anthropic-version: 2026-10-21`.

```bash
curl https://api.anthropic.com/v1/organizations/telemetry_destinations \
    -H 'Content-Type: application/json' \
    -H 'anthropic-version: 2026-10-21' \
    -H "Authorization: Bearer $ANTHROPIC_API_KEY" \
    -d '{"endpoint_url": "https://gateway.example.com", "workspaces": {"type": "all"}}'
```